**`REQUEST_TIMEOUT` and the second-request deadline work as a pair**

`REQUEST_TIMEOUT` gives each token refresh in Anthropic's Python sample for Linked billing (Claude Platform OAuth, beta) 2 seconds to reach `auth.claude.com` and 10 seconds to get an answer. `SECOND_REQUEST_DEADLINE_SECONDS` allows a resend of a lost refresh only within 4 seconds of the first send. Because 4 is below 10, a request that hit the read timeout is already past the deadline and never goes out again.

```python
REQUEST_TIMEOUT = httpx2.Timeout(10, connect=2)
SECOND_REQUEST_DEADLINE_SECONDS = 4  # keep this under the 10-second read timeout
```